**Clean-team matter in the AI Governance plugin: where do I record who can see the files?**

Use the "Notes on confidentiality" section of that matter's `matter.md`. The template in the ai-governance-legal matter-workspace skill, from Anthropic's claude-for-legal repository, gives each matter a confidentiality level of standard, heightened or clean-team. For a heightened or clean-team matter, this closing section is where three things are written down: why the matter has that level, who may see the matter files, and whether cross-matter context is permissible even if it is globally on. Cross-matter context refers to the `Cross-matter context:` flag in the practice-level CLAUDE.md, which governs whether a skill can read files across matter folders.